**When a message begins with a username**

A developer working on a community moderation bot tries sample posts from the command line. One post begins with "@maria", and she needs those characters to reach Claude as ordinary text.

Anthropic's `ant` CLI treats a leading `@` specially in two places: a request body passed on stdin and a structured flag value such as `--message`. There, a string that starts with `@` is read as a file reference and replaced by the contents of the file it names. To send a literal leading `@` instead, write it as `\@`, either unquoted or in single quotes:

```sh
ant messages create --model claude-opus-5-6 --max-tokens 1024 <<'YAML'
messages:
  - role: user
    content: '\@maria thanks for the tip'
YAML
```

In a JSON body, the escape is written `\\@`. Escaping also matters when a body can hold text from other people, because otherwise `ant` sends whatever local file the string names.